No API key has to be created or pasted to link Claude with a Merchkit product catalog, because the connection is made through OAuth in one click. The requirement that Merchkit's Claude marketplace listing names is a Merchkit account. A user who later wants to withdraw the plugin's access can do so anytime by going to Settings → API keys → Connected apps.